An owner without a website, or one who would rather skip having it read, loses nothing when setting up Anthropic's Small Business plugin. Claude is instructed to say as much and go directly to the onboarding interview questions. Reading the site is an optional shortcut, useful where a site exists but never required, according to the website-research reference of the plugin's smb-onboard skill.